Sommeliers at a wine importer want a quick digest of each producer's harvest report. The C# developer expected a single call that accepts a PDF and a question together.

With the Claude Files API, the job has two steps. The first call uploads the PDF and returns a `FileMetadata`. The second creates a message that refers to the file by that metadata's `ID`.

```csharp
FileMetadata meta = await client.Files.Upload(new FileUploadParams
{
    File = new BinaryContent
    {
        Stream = File.OpenRead("doc.pdf"),
        FileName = "doc.pdf",
        ContentType = new("application/pdf"),
    },
});

var message = await client.Messages.Create(new MessageCreateParams
{
    Model = "claude-opus-5-6",
    MaxTokens = 1024,
    Messages =
    [
        new UserMessageParam
        {
            Content = new List<ContentBlockParam>
            {
                new DocumentBlockParam { Source = new FileDocumentSource { FileID = meta.ID } },
                new TextBlockParam { Text = "Summarize this document." },
            },
        },
    ],
});
```

No beta header is involved, provided the Anthropic C# SDK is version 12.41.0 or later.